**Q: How up to date is Claude Sonnet 4.6, and would a newer model know about more recent things?**

The date to plan around is August 2025, the reliable knowledge cutoff of Claude Sonnet 4.6. That term means the date through which a model's knowledge is most extensive and reliable. Sonnet 4.6 also has a later training data cutoff of January 2026, but its knowledge is most dependable only up to the earlier date.

Current models do reach further. The reliable knowledge cutoff is June 2026 for Claude Fable 5.2 and Claude Haiku 5.5, and October 2026 for Claude Opus 5.6 and Claude Sonnet 5.6. Going from Sonnet 4.6 to Sonnet 5.6 moves the reliable cutoff forward by fourteen months.